Environment variables in a Claude Code cloud environment provide values that Claude can use during each run of a cloud scheduled task (formerly a routine, in research preview). They are visible to anyone who uses the environment. For that reason, in an Anthropic-hosted environment, keys for the APIs Claude calls during a run should be stored as network secrets instead. Some requests never get a network secret.